Consulting an advisor model, or setting `multiagent.type` to `multiagent_20261001`, works for a Claude Managed Agents agent on three platforms: Claude Models on Google Cloud (Anthropic managed), Claude Platform on AWS and the Claude API. Each has multiagent orchestration in beta across all models. A fourth platform has the same beta but supports neither option, since the agent's `multiagent` block there is limited to the `coordinator` type. That platform is Amazon Bedrock.